**Q: SRE here. My understanding is that agentic coding only helps with writing features and does nothing for on-call. Correct?**

Anthropic's guide on scaling agentic coding across an organization says otherwise. It lists automating incident response among the uses of agentic coding tools, the AI systems it describes as autonomous coding agents able to execute entire tasks with minimal human oversight. According to the guide, Site Reliability and DevOps teams can build custom agents that automatically triage and resolve on-call incidents. In that description the team builds the agent itself, and the agent's work covers both steps: triaging an incident and resolving it.